**Clicks in the browser use tool accept coordinates. Can `file_upload` point at an x/y spot on the upload button as well?**

It can't. In the Claude API's `browser_toolset_20260801`, the `target` of `file_upload` is a reference only, because the call needs the identity of the element. References such as `ref_12` are the tags that `read_page` and `find` put on elements.

The member sets files directly on an `<input type="file">` element, which is more reliable than driving a native file chooser. It takes `paths`, `document_ids`, or both:

```json
"input": {
  "target": { "type": "ref", "ref": "ref_12" },
  "paths": ["/home/user/uploads/summary.pdf"],
  "tab_id": "tab-2"
}
```

`file_upload` is disabled by default. Enable it in `configs` only if your executor confines paths to a dedicated, allowlisted upload directory.